**Q: My hunch is that "I'll know it when I see it" requirements are cheaper to pin down in a prototype than halfway through a build with Claude Code. Does Anthropic's Fable 5 field guide back that up?**

Yes. The author of "A field guide to Claude Fable 5" (claude.com, July 6, 2026) calls such requirements unknown knowns: criteria you can only define once you see them. In areas with many of them, the author recommends brainstorming and prototyping with Claude, because discovering them during implementation can be relatively expensive. Two reasons are given. Small changes in a feature or spec can cause drastically different implementations in code, and it can be more difficult for the agent to revert its previous changes.